Founding years distinguish three Select firms on the Service partners page of the Claude marketplace, going by their own entries. The 2011 firm, which builds electronic and hybrid trading platforms and modernizes legacy systems for capital markets and financial services, is 28Stone Consulting. The 2012 company, a European AI and custom software developer serving clients across 20 countries on 5 continents, is Accedia. The consultancy founded in 2016 that works with Claude and Salesforce is 10K Advisors.